**A different output limit for the second attempt**

The maker of a lab safety checklist generator caps replies from `claude-opus-5-5` at 1,024 tokens. If a request is refused and another model takes over, she wants that attempt to have room for 2,048.

Server-side fallback, the Messages API beta that retries a refused request on another model in one call, allows this. An entry in the `fallbacks` list names a model and can also change settings for that attempt, such as `max_tokens`. In the Python SDK:

```python
client = anthropic.Anthropic()

response = client.beta.messages.create(
    model="claude-opus-5-5",
    max_tokens=1024,
    fallbacks=[{"model": "claude-opus-5", "max_tokens": 2048}],
    messages=[{"role": "user", "content": "Draft a solvent storage checklist."}],
    betas=["server-side-fallback-2026-07-01"],
)
```

The list holds up to three entries, and each model must be among the requested model's permitted fallback models.